# Pairing Session: Why the Shell Command Won't Go Async

Two engineers are adding async tools, the Claude API feature for answering a slow tool call immediately and sending its outcome later, to a coding agent on `claude-opus-5-6`.

**Mara:** The tests take 4 minutes and the agent launches them through the bash tool. Can I mark that call as running?

**Deven:** No. Bash is an Anthropic-schema client tool, like the text editor, memory and computer use tools. Calls to those can't be async. Give the agent a custom tool for the slow command, say `run_tests`.

**Mara:** And any custom tool qualifies?

**Deven:** Only while the request defines it. If a later request drops the definition from `tools`, the call can't be async, so keep it there.

**Mara:** Then I reply with "The tests are still running" and I'm done?

**Deven:** The wording isn't what opens the call. A first result without `status` is final whatever its `content` says, and no late result is accepted for that call. You need the field:

```json
{
  "type": "tool_result",
  "tool_use_id": "toolu_01",
  "content": "Started job 12. The tests are still running.",
  "status": "running"
}
```

**Mara:** Walk me through the requests.

**Deven:** Declare the wait tool from the start, since that's how Claude waits for a result. Request 1 has the user's task, and Claude calls `run_tests`. Request 2 goes out immediately with that running result. In this example Claude says that the tests are running and calls `wait`.

**Mara:** Do I answer `wait` straight away?

**Deven:** Leave it unanswered until the run finishes. Request 3 then carries two blocks: the answer to `wait` and a second result for `run_tests` with the outcome. Claude's reply names the test that failed.